`BetaToolResultBlockParam.Content.ofString()` gives way to `ofBlocks()` when a tool under the Claude Java SDK's beta tool runner should have its result cached. The cache marker goes on an inner `BetaTextBlockParam`, since setting `cache_control` on the outer `tool_result` block is not currently supported by the Java runner. With `largeResult` as the tool's text:

```java
return BetaToolResultBlockParam.Content.ofBlocks(List.of(
    BetaToolResultBlockParam.Content.Block.ofText(
        BetaTextBlockParam.builder()
            .text(largeResult)
            .cacheControl(BetaCacheControlEphemeral.builder().build())
            .build())));
```